`this session signs in with an API key, an auth token, a profile or workload identity, so it can't send under your claude.ai login` is a Claude Code message about cross-session messaging, which is the sending of messages between Claude Code sessions. The cause is the way the current session authenticates. A session that uses any of those four sign-in methods is unable to send cross-session messages under your claude.ai login.